# Who do I ask? Access questions for Claude Platform features

Several Claude features depend on a person or system outside the development team. These answers show where each decision sits.

**Who creates the key for automating Claude Tag settings in Slack?**
The primary owner of your Claude Enterprise organization does. They create an Admin API key in claude.ai and give it the `read:claude_tag` or `write:claude_tag` scope. You then call the Claude Tag API, a beta that uses the `experimental-claude-tag-2026-10-21` header. Its `/v1/organizations/claude_tag/` endpoints read and change settings on Slack channels and workspaces, report the settings in effect in a channel along with their origin, and attach Access bundles. Claude Platform (Claude Console) organizations have no access to it.

**Who approves organization webhooks?**
Contact your Anthropic account team. This Admin API beta uses the `webhooks-2026-10-07` header and the `/v1/organizations/webhooks` endpoints. Its two event types concern user profiles, which identify your end customers to Anthropic: one fires when Anthropic restricts or bans a profile, and the other when that restriction or ban ends.

**Who controls access to Claude Models on Google Cloud (Anthropic managed)?**
Google Cloud IAM controls it. Anthropic operates the service, but you reach it through your Google Cloud project and are billed by way of Google Cloud Marketplace. It launched on October 22, 2026, and supports fast mode for Claude Opus 5.5.

**Who decides whether my app may use web fetch?**
Organization admins decide, on the **Capabilities** page of the Claude Console. They can disable it, or leave it enabled and list allowed or blocked domains. When it is disabled, Messages API requests containing the tool get a 400 error, whereas agents in Claude Managed Agents sessions receive an error result from `web_fetch`.